An engineer on a language-tutoring app that calls the Claude API tests a speed change alone on her eval. Responses look slightly faster, but the difference is smaller than the measurement noise. One colleague calls it a win and another wants it deleted.

A measured latency search, the staged process for weighing many changes on an eval, has a third status for this case: **can't tell**. It applies when the seconds are within the noise, or when quality is within the noise of the quality bar.

She records the status with a one-line reason and looks at the point estimate, the measured value itself. Where that estimate is favorable, as it is here, the change stays in play. It is then tried in a combination, a set of changes switched on together: all kept changes that cost neither quality nor money, plus this one.